An analyst may need a model edited without breaking its formula relationships, an error traced to its root cause, or an answer that cites the cells behind it. That analyst may then turn to a memo or deck and want the context carried along. Anthropic's guide "The AI investment firm" credits all of this to Claude for Microsoft 365, the product that runs within Word, PowerPoint, and Excel.